**Q: I'm new to Zoom development. If I want a meeting on my site, what ways are there to integrate it?**

The Zoom Meeting SDK for Web gives you two integration options, as described in the `zoom-meeting-sdk-web` skill from the partner-built Zoom plugin in anthropics/knowledge-work-plugins. The first is Client View, a full-page experience that shows the familiar Zoom interface. The second is Component View, an embeddable interface with a Promise-based API. Client View therefore gives visitors the Zoom look they already know across the whole page. With Component View, the meeting is embedded inside your own page and your code works with Promises.